**Worked Example: From Documents to Jira Work with Atlassian MCP**

Suppose that a developer using Claude Code has two documents to act on: notes from a team meeting and a specification stored in Confluence. The Atlassian MCP plugin from the Claude marketplace automates both conversions, since its listed workflows include making Jira tickets out of meeting notes and building organized backlogs, with proper Epic hierarchies, out of specification documents.

**Setup.** The developer begins by connecting an Atlassian Cloud account. After that, requests are written in natural language.

**The meeting notes.** The plugin's listing offers this prompt for the case: "Create Jira tasks from these meeting notes". A skill, meaning a named slash command, covers the same ground:

```
/capture-tasks-from-meeting-notes
```

It pulls the action items out of the notes and creates Jira tickets that are assigned.

**The specification.** Here the suggested wording is "Convert this spec document into a backlog with an Epic and child tickets". The Epic is the item under which the child tickets sit. The corresponding skill, which takes a Confluence spec and produces a structured Jira backlog, is:

```
/spec-to-backlog
```

**Follow-up requests.** Two further example prompts from the listing could come next. To look up background, the developer could write "Search our Confluence for documentation about the authentication system". To report on progress, the developer could write "Generate a weekly status report for the Engineering project and publish to Confluence".